On Monday morning, Dmitri notices that the handlers in his `~/.claude/settings.json` no longer fire in Claude Code. The ones in the repository's `.claude/settings.json` are silent too, and so is the one declared at the top of his custom agent's file.

His administrator has set `allowManagedHooksOnly` to `true` in managed settings, the configuration an organization deploys. With that value, Claude Code blocks user, project, and local hooks. It also blocks hooks declared in agent frontmatter, along with hooks and mods from installed plugins that managed settings don't force-enable. A mod is a plugin whose code registers hooks. Mods built into Claude Code are not affected and keep running.

If the administrator only meant to stop the mods that users install, this key is broader than needed. The setting for blocking only users' mods is `allowManagedModsOnly`, used instead of `allowManagedHooksOnly`.